An IT consultant is setting up software for a dental lab, and she keeps an inventory of what each add-on brings with it. Before connecting the lab's accounting system, Zoho Books, to Claude, she wants the exact names of the tools that the connection exposes.

The Claude marketplace listing for the Zoho Books plugin, at claude.com/marketplace/plugins/zohobooks, has a Tools list with four entries:

```
ZohoMCP_executeTool
ZohoMCP_getFeatures
ZohoMCP_getSchema
ZohoMCP_listTools
```

All four names begin with the prefix `ZohoMCP_`, and none of them is named after a particular accounting record such as an invoice or an expense. The consultant can copy these four identifiers into her inventory as the listed tools of the plugin, which lets users ask about accounting data and have Claude create and update records by chatting.